Every Friday, a coworking space's developer updates the room-booking agents by hand, and she wants merges to do that work instead.

A GitHub Actions workflow at `.github/workflows/ant-apply.yml` can run `ant apply`, the `ant` CLI command that syncs Claude API resources with files. Anthropic's example runs on `ubuntu-latest` on every push to `main` and has five steps:

1. Check out `main`.
2. Install the `ant` CLI.
3. Fetch the GitHub OIDC token.
4. Run `ant apply --yes .`.
5. Commit the lockfile, `claude-lock.json`.

The install step extracts the version 2.24.0 `linux_amd64` tarball from the `anthropics/anthropic-cli` GitHub releases into `/usr/local/bin`:

```bash
VERSION=2.24.0
curl -fsSL "https://github.com/anthropics/anthropic-cli/releases/download/v${VERSION}/ant_${VERSION}_linux_amd64.tar.gz" \
  | sudo tar -xz -C /usr/local/bin ant
```

The example has no pull request plan, so showing reviewers `ant apply --dry-run .` is a separate addition. She runs the first apply on her machine and commits the lockfile before enabling the workflow.